Gardeners upload full-size phone photos to a plant-identification app, and its cost per photo jumped after a move from Claude Haiku 4.5 to Claude Sonnet 5.6. The prompts and the photos are unchanged.

Higher limits for each image explain much of the jump. Claude Sonnet 5.6 allows 2,576 pixels on the long edge and 4,784 visual tokens (the tokens an image uses). Claude Haiku 4.5, Sonnet 4.6, Sonnet 4.5 and Sonnet 4 stop at 1,568 pixels and 1,568 visual tokens.

Large images use more tokens as a result. A 2,000×1,500 image uses about 2.5 times as many tokens on Claude Sonnet 5.6 as on those four models. The developer should rebuild the per-photo estimate from the new limits, then compare token usage on a few whole requests with typical uploads.